NumbersGame Ramp, a Claude marketplace plugin for accounting firms, can answer the question "What hasn't reached the books yet, and why?" A user asks Claude, and the plugin returns the client's Ramp bills that have not yet synced to QuickBooks or Xero. Every bill comes with its blocker, the reason it is held back, which is one of four: missing coding, a pending approval, a vendor not mapped, or entity Bill Pay accounts not set.